**Q: We process hundreds of unrelated documents in one job and, separately, run a step-by-step refactor. Is a lead Claude model with cheaper helper models right for both?**

Only the document job is a candidate. That design is called an orchestrator: a frontier Claude model plans and delegates bulk work to cheaper worker models. It buys something only when there is bulk to hand off, meaning many independent pieces, ideally too many for one context window.

The refactor is a single dependent chain. There, and on any work that fits in one context, the orchestrator pays for a plan, a handoff and a merge that a single model gets for free. In every such case Anthropic measured, the coordinator's model running alone at lower effort came out ahead. Validate the document pipeline as an architecture change before adopting it.